A catering-management vendor gives each restaurant group its own workspace for menus and supplier price lists stored with the Claude Files API. The team is now deploying through cloud providers and assumes that one workspace per customer separates access in the same way everywhere.

On two platforms, the cloud provider's IAM controls access to workspaces, and the two behave differently. On Claude Platform on AWS, an IAM policy can name a workspace to grant or deny access to it, so the vendor can write policies per restaurant group.

On Claude Models on Google Cloud (Anthropic managed), an IAM role applies to every workspace in the Google Cloud project. Workspaces in one project don't limit who can read, use, or manage their resources, so several customer workspaces in a single project do not restrict access among them. The team should read "Access on cloud platforms" before relying on workspaces for tenant separation.